**Is `00-naive.agent.yaml` the starting version of the agent in the Eval-Driven Agent Development workshop, with later versions numbered after it?**

That's correct. Anthropic's Eval-Driven Agent Development workshop iterates its slide-deck agent, a Claude Managed Agent, in rounds against an eval. The repository layout lists `resources/agents/00-naive.agent.yaml` as the baseline agent, and files numbered 01 to 04 define the agent for each round. The cloud environment is defined separately, in `resources/workshop-pptx.environment.yaml`. The baseline agent is a YAML definition, which makes it a different thing from the baseline score that `npm run eval -- --all --baseline` records for later eval runs to be compared with.